Halfway through a conversation, a home-renovation estimator moves from casual brainstorming to a detailed quote. It needs new instructions, a pricing tool and harder reasoning, yet editing the top-level Claude API request discards cached history.

Tools, system instructions and `effort` each have a cache-preserving route: a system message inside `messages[]`, after the cached prefix. An `effort` change takes this shape, with the chosen level replacing the dots:

```
{"role": "system", "content": [], "output_config": {"effort": ...}}
```

The three routes are gated separately. The `effort` one sits behind `mid-conversation-output-config-2026-07-01` and covers Claude Fable 5.2 and 5.1, Claude Mythos 5.2 and 5.1, Claude Opus 5.6, 5.5 and 5, Claude Sonnet 5.6 and 5.5, and Claude Haiku 5.5 (thinking on only). Tool changes use `tool_addition` and `tool_removal` blocks behind their own beta, while instruction messages need no beta header. Claude Opus 4.8, for example, supports those two but not the `effort` route.